At a trade show, a sales engineer from a robotics company has her phone stolen from the booth. The IT developer wants her Claude logins ended on every device, but she must stay on staff and keep working from her laptop once she logs in again.

For a Claude Enterprise (claude.ai) organization, the Admin API offers `POST /v1/organizations/users/{user_id}/sign_out`, which is in beta. It signs the member out of Claude on every browser and device and leaves her in the organization. The endpoint is meant for lost or stolen devices, security incidents, and investigations that come before a decision on removal. It needs an Enterprise Admin API key with the `write:members` scope and the header `anthropic-beta: admin-user-sign-out-2026-10-08`.

Tell her beforehand that the sign-out covers her whole Claude account. Her sessions in other organizations and on any individual plan end as well.